A request such as "build me a project tracker with a Kanban board" is the kind of description from which a new Lovable project can be created in Claude Code. After the project is created, the build is monitored, and the app can then be deployed to a public URL if the user wants that. The command that performs these steps is `/lovable:build`, one of three main commands in the Lovable plugin.